**When the question dialog shows up without a mod's content**

If Claude Code displays its question dialog and a mod's elements are missing from above it, the combined height may be too large. Height is measured as if the width were 40 columns, and the content of every mod counts toward one total. The Desktop app and the VS Code extension permit 48 rows, while the terminal permits 12. This is the limit on all mods' elements above the question dialog.